`claude_code`, `cowork`, `claude_science` and `claude_in_chrome` are values of `product_surface`, the product identifier in responses from the Compliance API's local session endpoints for Claude Enterprise organizations. Each marks a product running on the user's machine:

- `claude_code`: Claude Code in the terminal, in Claude Desktop, or in an IDE extension.
- `cowork`: Cowork in Claude Desktop.
- `claude_science`: the Claude Science desktop app (beta coverage).
- `claude_in_chrome`: Claude in Chrome's classic side panel and scheduled shortcuts (beta coverage).